A network failure during a Zoom meeting and a wait for the owner before joining get different retry handling. Reconnection backs off exponentially (2s, 4s, 8s) and gives up after 3 attempts by default, while joining repeats every 60 seconds, up to 5 attempts by default. These defaults belong to the C++ `BotConfig` struct in the Meeting SDK Bot (Linux) guide of the Zoom plugin for Claude:

```cpp
struct BotConfig {
    int join_retry_attempts = 5;          // Max join attempts (default: 5)
    int join_retry_interval_ms = 60000;   // Constant interval: 60s (default: 1min)
    int reconnect_max_attempts = 3;       // Max reconnection attempts (default: 3)
    int reconnect_base_delay_ms = 2000;   // Initial delay: 2s (default: 2s)
};
```